A Python research assistant for a gardening magazine pulls long articles through a search function, and the developer wants those results cached. The beta tool runner in the Claude API's Python SDK, which executes tools for Claude, allows results to be edited before they are sent.

With `runner` from `client.beta.messages.tool_runner(...)`, call `generate_tool_call_response()` when the stop reason is `tool_use`. It returns a dict shaped `{"role": "user", "content": [...]}`. Adding `cache_control` to its `tool_result` blocks enables prompt caching on them.

```python
for message in runner:
    tool_response = None
    if message.stop_reason == "tool_use":
        tool_response = runner.generate_tool_call_response()

    if tool_response is not None:
        for block in tool_response["content"]:
            if block["type"] == "tool_result":
                block["cache_control"] = {"type": "ephemeral"}

        runner.append_messages(message, tool_response)

    print(message.content)
```

Both the assistant message and the modified response go to `append_messages()`. That call stops the runner from auto-appending the original result.